**Which constraints narrow the certificate choice for an MCP tunnel before preference comes into it?**

Three constraints apply to a Claude Enterprise MCP tunnel, where the proxy (`mcp-proxy`) needs a server certificate from a certificate authority (CA) that the tunnel trusts:

- **Deployment tool:** If you deploy with `kubectl apply` or Kustomize, **Your own server certificate** is required.
- **Shared CA:** When several clusters share one CA, pick **Your own server certificate** or **Your own CA**. The **Setup token** option is out.
- **No setup token or no API access:** **Your own CA** is meant for a deployment that can't have a setup token or can't reach `api.anthropic.com`. You create that CA, and its key is in the deployment.

A Kustomize shop with two clusters on one CA therefore uses its own server certificate.